**Walkthrough: a scheduling agent whose tools follow a calendar connection**

A scheduling agent built on the Anthropic Python SDK tool runner should offer slot-finding only while a calendar is connected. Rewriting `tools` mid-conversation would miss the prompt cache for all earlier content, so the agent uses the `inline-tools-2026-09-15` beta. With it, `add_tools()` and `remove_tools()` send each change as a message while `tools` stays as first passed. The beta must be listed by hand. Below, `get_time` and `find_free_slots` are `@beta_tool` functions and `calendar` is application code.

```py
runner = client.beta.messages.tool_runner(
    max_tokens=1024,
    model="claude-sonnet-5-6",
    betas=["inline-tools-2026-09-15"],
    tools=[get_time],
    messages=[{"role": "user", "content": "Find a slot for a 30 minute call with Sam next week."}],
)
for message in runner:
    if calendar.just_connected():
        runner.add_tools(find_free_slots)
    if calendar.just_disconnected():
        runner.remove_tools(find_free_slots)  # or by name: "find_free_slots"
```

**On connection**, the definition goes out in a `role: "system"` message right after that turn's tool results, and `find_free_slots` can be called from that request on. Were a tool of that name already present, the new function would replace it immediately, even for a call in the current message.

**On disconnection**, the runner stops running the function at once. A call already made in the current message receives the "not found" error result that an unknown tool gets. Reconnecting calls `add_tools()` again, which brings the tool back. For a server tool, removal would only tell the model.

**On timing**, several changes during one message share one system message, in the order made, and changes made before the loop follow the initial messages. After a `pause_turn`, they wait one more request. Changes pending when the run ends are never sent.